# Test plan: three ways to shorten a Claude Opus 5.5 agent's run

**Goal.** Find the latency lever with an acceptable price for our research agent. Every arm runs the same tasks, and we record time, cost and score against the unchanged agent at `medium` effort.

**Arm A: the clock.** Make two changes together. State that time matters, either in the first `user` message or in the system prompt, and show the elapsed time on every request. Anthropic's results for a single Opus 5.5 agent at `medium` give a range to expect:

| Set | Time on the typical task | Score |
| --- | --- | --- |
| DRACO (research) | 47% less, at 60% lower cost | 4.1 points lower on average |
| HLE | 14% less | — |
| Internal physics set | 7% less | 3.0 points lower |

Since points can be lost, this arm is adopted only after our own scores are checked. The Claude Cookbook recipe "Multi-agent teams under latency pressure and budgets" has working code that applies both changes to a team of agents.

**Arm B: `low` effort.** Anthropic measured larger time and cost savings from this than from the clock, along with a larger loss of score.

**Arm C: fast mode.** Add the following to the request:

```
speed: "fast"
```

Claude Opus 5.5 and Claude Fable 5.2 accept it. Output tokens arrive up to 2.5x faster per second, and tokens are billed at twice the standard prices. The setting stays fixed for each conversation in this arm, because a mid-conversation speed switch misses the prompt cache.

**Decision.** Arms A and B spend score to gain time, and arm C spends money.